Any full calendar month fits within the date range of one Claude Enterprise report on claude.ai projects, because the range can be as long as 31 days. That maximum applies to the Usage and Cost Analytics API's beta grouping by project, project tag or the two together, which requires access to project tags. Filtered reports, daily (`1d`) reports and token usage reports share the 31-day figure. Other limits govern requests that use time buckets shorter than a day or other dimensions.